**Q: I'm taking over the budget for our Claude Enterprise plan and see Standard and Premium seats. How are those charged, and where do I get the actual numbers?**

Those seat types mean you're on a legacy seat-based Enterprise plan. It bills a flat monthly fee for each seat, and the fee includes that seat's usage limits, which are higher on Premium than on Standard. This structure differs from the usage-based model that new Enterprise contracts use.

For the specific prices, go to your organization's Anthropic Contact or to Anthropic's Sales team. When you plan ahead, account for the plan moving to the usage-based single Enterprise seat model at your next contract renewal.